One to three items cannot cover a parent standard that spans several sub-parts. For that reason, the k12-check-for-understanding skill in the anthropics/k12-teacher-skills repository usually anchors its formative math check on a sub-part instead of the parent. The cue for this choice comes from the Learning Commons Knowledge Graph lookup: `find_standard_statement` returns a result with `subStandards` present.